**Q: How do I cap the rate at which Zoom preview video updates in a WPF window?**

A timestamp comparison does it in the Zoom plugin's UI Integration Guide for Zoom Video SDK Windows, in Anthropic's knowledge-work-plugins repository. The guide's WPF handler, `OnPreviewVideoReceived`, throttles frames to about 30 fps with two lines:

```csharp
// Frame throttling (~30fps)
if (DateTime.Now - _lastPreviewVideoUpdate < _videoUpdateInterval) return;
_lastPreviewVideoUpdate = DateTime.Now;
```

When the time elapsed since `_lastPreviewVideoUpdate` is less than `_videoUpdateInterval`, the handler returns early and that frame is not shown. Otherwise it records the current time in `_lastPreviewVideoUpdate` and goes on to display the frame. The check comes after the handler has confirmed UI-thread access with `Dispatcher.CheckAccess()` and before it assigns the frame to `SelfVideoImage.Source`.